A regional office of a hotel chain has its own workspace on Slack Enterprise Grid. Its admin plans to uninstall Claude to start from a clean slate, but a peer at another office did the same and found Claude still answering.

The cause is a second installation. If the Grid is connected to Claude and an org-wide installation of the Claude app for Claude Tag also includes the workspace, uninstalling the workspace's own installation leaves Claude working there, and the workspace's Claude data on Anthropic's side might not be deleted.

Order matters. To have the data deleted, the admin asks a Slack Org Owner or Org Admin to remove the workspace from the org-wide installation before uninstalling. If the office decides to keep the data, the admin leaves the workspace's own installation in place.